**Q: Generating a thin HTTP client for Managed Agents deployments. What verb and path for each operation?**

All six use `POST`. A scheduled deployment in Claude Managed Agents (beta) runs an agent on a cron schedule. Creation goes to the collection path, a configuration change goes to the deployment's own path, and the other four actions are sub-paths of that:

```
POST /v1/deployments                          CreateDeployment
POST /v1/deployments/{deployment_id}          UpdateDeployment
POST /v1/deployments/{deployment_id}/pause    PauseDeployment
POST /v1/deployments/{deployment_id}/unpause  UnpauseDeployment
POST /v1/deployments/{deployment_id}/archive  ArchiveDeployment
POST /v1/deployments/{deployment_id}/run      RunDeployment
```

The `{deployment_id}` value is the ID that starts with `depl_`. Because you are writing the client yourself, each request needs `anthropic-beta: managed-agents-2026-04-01`, an `anthropic-version` header such as `2026-10-21`, and an API key in `x-api-key` or `Authorization: Bearer <key>`.